The `org:admin` scope is what an `ant` CLI login requests to get an interactive OAuth token for Anthropic's Admin API, the organization-management endpoints under `/v1/organizations/*`. Request it under a dedicated profile such as `admin`, which stops routine commands from running with elevated access. Before logging in, list the profiles and write down the one marked `*`. That is the active profile, and it is the one to reactivate when the admin work ends.

```bash
ant profile list
ant auth login --profile admin --scope "org:admin" --base-url https://api.anthropic.com
```